"View all projects" is a permission in Claude Security, the vulnerability scanning beta on Enterprise plans, with a notable effect on projects moved from the earlier version. Members who have it can see moved projects that were private before the move, together with their findings. This holds even for repositories that those members can't access on GitHub.